**Stop the action if my hook script fails?**

*If my Claude Code hook script fails, I'd rather the tool call not go ahead. Is there a switch for that?*

There is: command hooks accept an optional `onFailure` field, which decides whether the action that triggered the hook proceeds when the hook fails. It takes one of two values, `"continue"` or `"block"`, and `"block"` is the one for your case. The field requires Claude Code v2.1.295 or later, so check your version before relying on it.

This configuration applies it to a script that runs before each Bash tool call:

```json
{
  "hooks": {
    "PreToolUse": [
      {
        "matcher": "Bash",
        "hooks": [
          {
            "type": "command",
            "command": "/path/to/check.sh",
            "onFailure": "block"
          }
        ]
      }
    ]
  }
}
```